A landscaping design service quotes customers a fixed price, and its owner allows $25 of agent spend per garden plan. The developer's draft starts the run first and intends to attach the limit in a second step once the customer confirms.

That order fails with Managed Agents, because a budget can't be added after the session is created. The budget goes into the beta C# call that creates the session, and its amount is written in cents. This example also enables async tools through `AsyncTools`:

```csharp
using Anthropic.Models.Beta.Sessions;

var session = await client.Beta.Sessions.Create(new()
{
    Agent = agent.ID,
    EnvironmentID = environment.ID,
    AsyncTools = new BetaManagedAgentsSessionAsyncToolsEnabledParams(),
    Budget = new() { MaxListCost = new() { Amount = "2500", Currency = "USD" } },
});
```

`"2500"` in `"USD"` means $25.00. The `agent` and `environment` objects come from earlier setup.